**Q: I store each skill version's timestamp and show `displayTitle` in our UI. Why did both break when we moved past PHP SDK 0.44?**

Version 0.45.0 of the Anthropic PHP SDK (2026-08-31) changed those fields in the beta Skills service, `$client->beta->skills`:

| Before | Since 0.45.0 |
|---|---|
| `displayTitle` | `displayName` |
| `latestVersion` | `latestVersionID` |
| `Version*Response` | `SkillVersion` / `DeletedSkillVersion` |

The first two are `BetaSkill` properties, and `displayName` also replaced `displayTitle` as the `create()` parameter. The version classes live in the `Anthropic\Beta\Skills\Versions` namespace. The Unix-timestamp `version` property was removed, and a `SkillVersion` is addressed by its `id`, which has the form `skver_…`. Store that `id` in place of the timestamp.